Retiring a workspace through the Claude Admin API is done by archiving it: the operation is named `archive` in both the SDKs and the `ant` CLI. The other workspace operations are creating, listing and updating, plus fetching a single workspace with the SDK's `retrieve`. To see what exists first, run the CLI list, where `--limit` caps the results:

```bash
ant beta:organization:workspaces list --limit 10
```

These operations sit on `client.beta.organization.workspaces` in the Python SDK (releases from August 26, 2026 on) and at `/v1/organizations/workspaces` over HTTP.